Looking for setup steps that match the sandbox service you already run code on? For Claude Managed Agents self-hosted sandboxes (beta), which take an agent's tool execution out of Anthropic-managed cloud sandboxes, several providers have written those steps for their own platforms. Among the publishers are Superserve, Namespace, and Modal, along with E2B, Daytona, and Blaxel. Modal's guide is a GitHub repository, `modal-labs/claude-managed-agents-modal-sandbox`.